**`bundles.targets.create` for Claude Tag (Anthropic TypeScript SDK, beta)**

`client.beta.organization.claudeTag.bundles.targets.create` makes a new target on a Claude Tag bundle. The bundle is chosen by `bundleID`, the first argument, and a parameters object comes after it. This method, part of the SDK's beta namespace, sends POST /v1/organizations/claude_tag/bundles/{bundle_id}/targets and returns a `BetaClaudeTagBundleTarget`.

```ts
// POST /v1/organizations/claude_tag/bundles/{bundle_id}/targets
// -> BetaClaudeTagBundleTarget
client.beta.organization.claudeTag.bundles.targets.create(bundleID, { ...params })
```